Rhiannon administers the network at a field office where scripted Claude Code runs sometimes stall. She wants to separate requests that got an error back from requests that heard nothing in time, and to know how long each silent wait lasted.

Claude Code emits a `system/api_retry` event in the `stream-json` output of `claude -p` before retrying a failed API request. The event has an optional `no_response` object, present only when the failed attempt got no response headers in time. Inside it, `waited_ms` is how long that attempt waited, and `retry_wait_ms` is how long the retry will wait.

```bash
jq 'select(.type == "system" and .subtype == "api_retry" and .no_response != null) | .no_response'
```

The object requires Claude Code v2.1.261 or later, so on an earlier version its absence tells Rhiannon nothing about the cause.